Helen edits a monthly newsletter for a neighborhood computer club, and several members use Claude on the Free plan. She was writing a short item about a model that had disappeared from the app and needed two dates: when people were told, and when it actually went away.

Anthropic made the announcement on October 15, 2026, that Claude Haiku 4.5 would leave the model selector, the menu for picking which model responds. The removal took effect two weeks later, on October 29, 2026. Helen's item can add that the change covered chat, Claude Cowork, and Claude Design on the Free, Pro, and Max plans, Claude Desktop and Claude Mobile included, and that Claude Haiku 5.5 was the replacement. It did not touch Haiku 4.5 in Claude Code, on Team and Enterprise plans, or on Claude Platform (API).